**Weird bug: I only tweak `max_tokens` in my TypeScript tool runner loop, yet Claude's last turn vanishes from the next request. Why?**

That's how the TypeScript tool runner (beta) in the Claude SDK is designed. `runner.params` exposes the current request parameters, and `setMessagesParams()` replaces them. Calling it inside the loop, or calling `pushMessages()`, tells the runner that you now manage state. This call is enough:

```typescript
runner.setMessagesParams((params) => ({ ...params, max_tokens: 2048 }));
```

The runner drops the assistant message and tool result from that iteration and sends the next request with your state. The effect is useful for retrying a turn. If you want the turn kept, add the assistant message and a tool result yourself. Python's `set_messages_params()` behaves differently and keeps the automatic append.